Cyclists describe their bikes to a parts compatibility checker, and Claude searches the web for matching components. Simple questions finish, but one involving an old frame and several parts stops before any recommendation appears.

Web search is a server tool on the Claude Messages API, run inside a server-side sampling loop. That loop has an iteration limit, 10 iterations for each request by default. On reaching it, the API returns `stop_reason: "pause_turn"`, which means that the turn is unfinished and can be continued.

Any agent loop that uses server tools should handle this value. The checker keeps the earlier messages, adds the response's `content` unchanged as an `assistant` message, and sends the request with the same `tools` and no user message after it. If the request enables Resumable Messages (beta), the turn is continued with its resumption token instead.